Hana connects a museum's collection database to Claude through an MCP server that exposes dozens of tools. She wants nearly all of them treated the same way, with a couple of exceptions, and she would rather not configure each one separately.

The Claude beta Messages API has a tool type for this, `BetaMCPToolset`, a member of the `BetaToolUnion` of tool definitions. It holds the configuration for a group of tools from an MCP server. Two settings can be applied to all tools from that server: their enabled status and `defer_loading`. On a custom tool, `defer_loading` set to true keeps the tool out of the initial system prompt and loads it only when tool search returns it via `tool_reference`. Optional per-tool overrides cover the exceptions, so Hana sets the server-wide behavior once and overrides the few tools that differ.